**Q: In Go, the error tells me to set `safeguards_storage` to `none`, but I see no field spelled that way. And won't a resend apply things twice?**

My Claude Admin API workspace request, which involves Enterprise Frontier Safeguards (beta) customer-owned storage, reported that some changes might have been saved and others not.

**A:** Go and C# spell it `SafeguardsStorage`, while Java and PHP use `safeguardsStorage`. Since your response's message asks for it, set that field to `none` first, and then send the same request again. Resending won't double anything, because changes that were already saved aren't repeated. Always read the message on a partial save: the `none` step is needed only when the message calls for it.